Kwame maintains an internal dashboard for a company's travel desk. The trip records show each carrier only as a short code, and colleagues keep asking him which airline each one means. He has hundreds of rows to make readable.

The `airline-code-lookup` component of the Amadeus Travel Builder plugin for Claude addresses this. According to the plugin's marketplace listing, it is for writing application code that calls the Amadeus Travel Builder APIs to resolve airline codes to airline business and common names. It handles two kinds of identifying code, IATA and ICAO, and it works one at a time or in batches.

Batch lookups fit Kwame's long table of records, while a single lookup fits a screen that displays one trip. The plugin is made by Amadeus and is available through "Add to Claude" on its Claude marketplace page.